**Desktop extension permissions and data**

A desktop extension is a local Model Context Protocol (MCP) server, packaged with MCPB (MCP Bundles), that runs on the user's device inside Claude Desktop. It runs with that user's own permissions, so it can access only what the user can access. It transmits no data unless the extension is explicitly designed to do so, which means an extension built to send data can still send it.